**Frequently asked questions: getting a first reply from a Claude Managed Agents session in PHP**

These answers cover the beta Managed Agents methods under `$client->beta` in the Anthropic PHP SDK. A session is one run of an agent that already exists, and its events arrive over server-sent events (SSE).

*Can the SDK's default HTTP client read the event stream?*
No. A session's event stream is open-ended, and PHP's default PSR-18 client buffers the response. With no end of body to reach, the call never returns. The stream needs an HTTP transporter that streams.

*What do I pass instead?*
Create a Guzzle client with the `stream` option and supply it as the `transporter` request option:

```php
$streamingClient = new GuzzleHttp\Client(['stream' => true]);

$stream = $client->beta->sessions->events->streamStream(
    $session->id,
    requestOptions: ['transporter' => $streamingClient],
);
```

*Does that change how my other calls are sent?*
It doesn't. The option belongs to that one request, so everything other than `streamStream()` continues on the default client.

*What does my prompt look like on the way in?*
It is an event of type `user.message` whose `content` is a list of blocks:

```php
$client->beta->sessions->events->send(
    $session->id,
    events: [
        [
            'type' => 'user.message',
            'content' => [['type' => 'text', 'text' => 'Review the auth module']],
        ],
    ],
);
```

*Should I send first and connect afterwards?*
Connect first. The stream carries only events that occur after it opens, so anything emitted between an early `send()` and a late `streamStream()` can be lost to your loop. A turn runs as `streamStream()`, then `send()`, then `foreach ($stream as $event)`, and finally `$stream->close()`.